**What cookbook-audit expects in a conclusion**

The cookbook-audit skill in Anthropic's claude-cookbooks repository says that a cookbook notebook's conclusion must include four elements:

- **Recap**: maps back to the learning objectives.
- **What was accomplished**: summarizes the key points.
- **Application guidance**: shows how to apply the lessons to the user's context.
- **Next steps**: offers related resources or ideas to pursue.

The learning objectives are the "By the end of this cookbook, you'll be able to..." bullet points stated in the introduction. The skill labels the conclusion itself "Recommended".